**Q: My job sends the same long prefix to the Claude API exactly twice. Worth caching, or a waste?**

Take a model whose cache reads cost about 0.1× base input, and count in multiples of the prefix's normal input price.

With the 5-minute TTL, two requests break even: one write plus one read is 1.25× + 0.1× = 1.35×, against 2× uncached. Your job is covered, provided the second request starts before the entry expires.

The 1-hour TTL needs at least three requests: one write plus two reads is 2× + 0.2× = 2.2×, against 3× uncached.

Read prices differ by model. They are 0.05× on Claude Opus 5.6, Opus 5.5, Sonnet 5.6 and Sonnet 5.5, and 0.025× on Fable 5.2, Mythos 5.2, Fable 5.1 and Mythos 5.1, which moves these break-evens proportionally.